**Q: Filling out a feature comparison sheet. What are the release status, header, platforms and retention behavior for Claude Managed Agents workflow runs?**

Workflow runs, the background executions of programs that an agent writes to coordinate many agents, are in beta. The beta header is `managed-agents-2026-04-01`. Three platforms offer them, each in beta: the Claude API, Claude Platform on AWS, and Claude Models on Google Cloud (Anthropic managed). They are not eligible for zero data retention (ZDR), with a single exception for self-hosted Managed Agents under Legacy ZDR. Sessions are stateful resources, so a session's transcripts persist until you delete them, including after a run has ended.